An empty credential store already exists for Alice, a property manager using a tenant-messaging tool, and she has just authorized Slack. The Java developer now wonders how her login gets into that store.

In Claude Managed Agents (beta), the store is a vault, and each login inside it is a credential. The Java SDK adds one through the `credentials()` sub-service of `vaults()`. The vault ID goes first, as a plain argument, and `CredentialCreateParams` follows with a display name and the auth details:

```java
var credential = client.beta().vaults().credentials().create(vault.id(),
    CredentialCreateParams.builder()
        .displayName("Alice's Slack")
        .auth(slackAuth) // built with BetaManagedAgentsMcpOAuthCreateParams.builder()
        .build());
```

Here `slackAuth` describes the OAuth login for the Slack MCP server. The credential has a display name of its own, separate from the vault's. Keeping `credential.id()` is worthwhile, because rotating the token later requires it.